**Telling a tunnel ID from a certificate ID**

A support lead, Noura, has two unlabeled strings pasted into a chat by a teammate. One begins with `tnl_` and the other with `tcrt_`. She has to enter them in the right boxes of the team's lookup tool and can't tell which is which.

The tool calls Get Tunnel Certificate, a beta endpoint of the Claude Admin API that retrieves a certificate registered on an MCP tunnel. Its example response gives her a pattern to compare against. There, the certificate's `id` is `tcrt_01JmWq4ZxnBvR7tKpY2sLdH9`, the `tunnel_id` is `tnl_01Hx9Kp2RtQvMn3sWbYdLcF8`, and `type` is `"tunnel_certificate"`. Going by that example, the `tnl_` string fills `{tunnel_id}` and the `tcrt_` string fills `{certificate_id}` in `GET /v1/organizations/tunnels/{tunnel_id}/certificates/{certificate_id}`.

The endpoint is deprecated and will be removed after a migration window, so the tool's owner should plan a move to `/v1/tunnels` on the Claude API.